An infrastructure architect has been asked whether adopting a new security tool means copying all the company's logs into yet another central store. She would rather leave them in the systems that already hold them. With the Vega platform, as described in its Claude customer case study, no such move is required. Vega works directly on security data where it lives, without ingestion or centralization. What runs on that data is an agentic cyber defense loop, a repeating cycle carried out by AI agents in four stages: detection, triage, investigation and optimization. Claude serves as a reasoning engine behind the loop. The approach addresses a problem the case study describes in large enterprises, where security data is spread across dozens of tools and cloud environments and gathering all of it in one place is often too complex and cost-prohibitive.